**Q: The listener certificate on our Claude Code self-hosted Agent Proxy needs renewing. Can't I just sign a fresh one with the serving CA we already have?**

You can't, because the CA script deletes the serving certificate authority's key. Renewing the listener certificate means replacing the serving CA as well.

Run the CA script with `DEST` set to a new folder. From its output, use only these new files:

* `serving-ca.crt`
* `tls.crt`
* `tls.key`

Before you restart the proxy with them, every runner must trust the new CA beside the old one, and running runners must be replaced, which interrupts their sessions. When you finish, delete the `DEST` folder, because it still contains private keys.